Applying the `auto` policy, under which a tool call can pause for approval, to every tool of a Claude Managed Agents agent means writing it in two places. A custom tool takes it right beside `name`, `description` and `input_schema`, as `"permission_policy": {"type": "auto"}`. The built-in toolset takes it one level down, as the Python dict below shows. When nobody is watching the run, answer paused calls with `deny`.

```python
{
    "type": "agent_toolset_20260401",
    "default_config": {"permission_policy": {"type": "auto"}},
}
```